# Decision Guide: Where Does This Material Belong in a Custom Skill?

A custom skill for Claude is a folder that contains `SKILL.md`, its instruction file, and optional supporting folders beside it. These questions sort each piece of material.

**Does Claude need it on every use of the skill?** Put it in `SKILL.md`. Claude reads that whole file each time the skill loads. Aim to keep it under 500 lines.

**Is it long and needed only sometimes?** Give it a separate file that `SKILL.md` points to. Claude opens such a file only when a step calls for it, so the skill loads quickly and more of the conversation remains for the real task. The folder depends on the kind of material:

| Material | Folder |
| :- | :- |
| Additional documentation for Claude to read when needed | `references/` |
| Templates, images, lookup tables, schemas | `assets/` |
| Executable code | `scripts/` |

**Have you told Claude when to open it?** Name every supporting file in `SKILL.md` at the step that uses it, as in "Fill in `assets/report-template.md`". That mention is how Claude knows the moment to open the file.

**Does one file cover several subjects?** Split it. Each supporting file should stay focused on one thing, so writing rules and a slide outline go in separate files such as `references/voice-and-tone.md` and `assets/slide-template.md`.

**Is it an API key, password, or other credential?** It belongs nowhere in the skill, including `scripts/`, because every person who is given the skill receives its files. If the work requires an outside service, have Claude use a connector for that service. A connector supplies access to the service, and each person signs in to it with their own account.